# Decision guide: calendar, email, chat and knowledge base tools for the product-management plugin

Anthropic's product-management plugin, published in `anthropics/knowledge-work-plugins`, sorts connected tools into categories. Its files name each category with a placeholder that begins with `~~`. For every category it has *included servers*, meaning MCP servers (tool connectors) that come with the plugin, and *other options*, meaning alternative products that it lists for the same role. This guide covers four categories.

**If your schedule and mail are in Google's tools:** the included servers already match. Google Calendar is included for `~~calendar`, and Gmail is included for `~~email`.

**If your schedule and mail are in Microsoft 365:** you are using the listed alternative. Microsoft 365 is the one other option named for `~~calendar`, and it is also the one named for `~~email`.

**If your team talks in Slack:** the `~~chat` category includes a Slack server.

**If your team talks in Microsoft Teams:** it is the other option listed for `~~chat`.

**If your documents are in Notion:** the `~~knowledge base` category includes a Notion server.

**If your documents are in Confluence, Guru or Coda:** these three are the other options listed for `~~knowledge base`.

Taken together, a team on Google Calendar, Gmail, Slack and Notion finds all four of its tools among the included servers. A team on Microsoft 365, Microsoft Teams and Coda finds its tools in the other-options lists for all four categories, with Microsoft 365 appearing for both calendar and email.